**Briefing: evidence standards in Clinical Trial Forecast reports**

*Subject.* The Clinical Trial Forecast skill in Anthropic's anthropics/life-sciences repository produces a cited report on a registered trial's probability of success. Its style guide, loaded into every report-writing prompt, sets four standards for how claims are supported.

*Support for headline claims.* Each one must rest on its primary source, quoted with the exact figure and the condition under which it holds. It also needs real-world examples: 2–3 trials or programs, named and given with ids, that actually did the thing or showed the number. The guide expects readers to ask "is that real? have others done it? could this be a misread?". The report's text deals with the first two questions, and the verification pass deals with the last.

*Handling of numbers.* A number is never presented alone, because its conditions travel with it. It carries its unit and its timepoint. Passing a number through "project knowledge" is described as laundering and is forbidden; the original primary citation is carried forward instead.

*Calibration.* Words of certainty such as "will", "cannot" and "unreachable" may not be attached to estimates or to evidence of medium or low confidence. A headline claim shows its confidence level (H/M/L, for high, medium or low) and the assumption that bears its load. Derived numbers are reported as ranges and not as points. The prose may not exceed the confidence of the material it rests on.

*Facts versus ideas.* A reader must always be able to separate a cited fact from the report's estimate, from an assumption and from the sponsor's plan. A registered design element counts as the sponsor's disclosure, as does the framing of a press release. Neither is ever treated as an observed fact.